A junior accountant has a list of token movements from one transaction in front of him. Each row has a quantity, but he cannot tell which tokens came in and which went out.

In TRES Finance data, the direction is carried by the `balanceFactor` field on each sub-transaction, which is one individual token movement listed in a transaction's `children[]`. A value of `1` means an inflow, and a value of `-1` means an outflow. The separate `amount` field holds the quantity moved. The `tres-tx-story` skill in the TRES Finance plugin for Claude Code requests `balanceFactor` in its transaction query and extracts it for every child. In the skill's flow diagram, outflow arrows run from wallet to contract in the left half, and inflow arrows run from contract to wallet in the right half.